Claude via AWS AI Factories serves Claude through Amazon Bedrock inside the AWS AI Factory, the dedicated deployment that AWS builds and operates in a customer's data center. Inference, the step in which the model processes a prompt and produces a response, runs entirely on AI infrastructure in that data center. As a result, Anthropic says, inputs and outputs stay on premises.